**One Issue, Three Presentations: A Canopy Comparison**

The Canopy build plan (`prompts/canopy/BUILD_PLAN.md`), a specification for a JIRA-like app in Anthropic's archived anthropics/riv2025-long-horizon-coding-agent-demo repository, shows the same issue differently in the backlog, on the Kanban board and in the detail panel's sidebar.

| | Backlog row | Board card | Detail sidebar |
|---|---|---|---|
| Size | Minimum height 40px | 12px padding, 8px border radius | 200px wide, right side of panel |
| Labels | 2 pills visible, then "+N more" | Maximum of 3 | Pills, multi-select dropdown |
| Assignee | 24px avatar | Avatar in bottom row | Avatar and name, dropdown |
| Story points (estimate) | Badge, if set | Badge, if set | Number input |
| Due date | Colored if overdue | In bottom row | Date picker |

Backlog rows also include a checkbox for bulk selection, a colored type icon, a clickable issue key, a summary truncated with an ellipsis and a priority icon. Their drag handle is six dots and becomes visible on hover.

Cards are white with a subtle shadow. They display the type icon beside the key and allow the summary 2 lines at most. Clicking a card opens the issue, as does pressing Enter, and Space selects the card.

The sidebar lists the most fields of the three. Besides those in the table, it has Reporter, which is usually read-only, along with Priority, Sprint, Epic and Components. Its Time Tracking field holds an estimate (for example "2h" or "1d"), time spent (for example "3h 30m") and a button for logging work. Any custom fields that have been defined appear there too, and the created and updated timestamps sit at the bottom.